**I run a big book of accounts plus a pile of inbound leads. What does Anthropic's Sales plugin offer for sorting and planning all that?**

Five skills in Anthropic's Sales plugin, from the anthropics/knowledge-work-plugins repository, address it.

On leads, `lead-triage` scores an inbound lead or ranks a backlog against your ICP (ideal customer profile) and recommends next actions, while `route-lead` decides who owns an unrouted lead or opportunity and drafts the handoff notes.

On accounts, `account-tiering` scores and tiers a list of accounts or your whole book by fit and engagement. `account-plan` builds or refreshes a strategic account plan and syncs key fields to the CRM. `expansion-whitespace` finds expansion plays in an account or book, with evidence and the opportunities to create.